Looking into a charging session that failed or got stuck, checking the cost breakdown of a charge, and pulling a charger or utilisation report are everyday jobs in EV charging operations. So are listing sites and charge points and managing teams, price groups and webhooks. The Claude marketplace listing for the Monta plugin names each of these as something users can do once Claude is connected to Monta's hosted MCP server.